`~/.claude.json`, `~/.claude/settings.json`, and `~/.claude/plugins/` should not be deleted when you clean up Claude Code data, because they hold your account details, preferences, and installed plugins. Claude Code's application-data paths under `~/.claude/` are different: you can delete those yourself. The exception is a set of state files to keep, namely `.credentials.json` (login credentials), `agent-memory/` (subagent memory), and `jobs/` and `daemon/` (background session state).